**Q: When would I build my own GitHub App for the Claude Code GitHub Action instead of installing the official one, and what permissions does it take?**

Create a custom GitHub App when you run the action through a cloud provider (Amazon Bedrock, Google Cloud's Agent Platform, or Microsoft Foundry) and want only the three permissions that the Claude Code GitHub Action uses, rather than the official Claude GitHub App's full set. The app serves as the identity through which the action pushes commits and posts comments. Register it with webhooks disabled, since this integration doesn't use them, and grant these repository permissions:

- **Contents:** read and write
- **Issues:** read and write
- **Pull requests:** read and write